To read a service account (a named non-human identity in an Anthropic organization) from Terraform, a configuration supplies a single value: the account's ID, as a String. Nothing else can be set, because the ten remaining attributes, such as `description`, `id` and `archived_at`, are read-only strings. The argument that takes the ID is `service_account_id`, and it is the only required argument of the Anthropic Terraform provider's `anthropic_service_account` data source.